**Q: Am I right that, for Google Drive, the Brand Voice plugin suggests filtering by who owns a file?**

You are. The Google Drive tips in the discover-brand skill of Tribe AI's Brand Voice plugin include searching by owner, specifically marketing team members, to surface brand-owned content. The other tips are to check shared drives, because brand materials often live in team-wide shared drives, and to look for recently modified brand documents in order to find the latest version. The tips also note that Google Docs and Slides are common formats for living brand documents, and they suggest checking for Google Slides presentations that contain brand overview decks.